To set a Claude Tag Bundle so that Claude can write to `acme/api` and `acme-labs/*` on GitHub and only read `acme/docs`, post both lists as JSON from the command line. `$BUNDLE_ID` holds the Bundle's `capp_` identifier and `$ANTHROPIC_API_KEY` supplies the bearer token:

```bash
curl https://api.anthropic.com/v1/organizations/claude_tag/bundles/$BUNDLE_ID/repositories \
    -H 'Content-Type: application/json' \
    -H 'anthropic-version: 2026-10-21' \
    -H 'anthropic-beta: experimental-claude-tag-2026-10-21' \
    -H "Authorization: Bearer $ANTHROPIC_API_KEY" \
    -d '{"read_only_repositories": ["acme/docs"], "repositories": ["acme/api", "acme-labs/*"]}'
```

The command calls the Claude API's beta Update Bundle Repositories endpoint.